Silence on an incident thread is not enough for Claude to report the incident as looking abandoned in Anthropic's On-Call Kit. Quiet for a period the team sets (the template's placeholder is 24h) is only one of three required conditions. The alert channels must also have gone the last hour without naming the incident, and current data must show no sign of its specific symptom. An unfinished run or window cannot satisfy that last condition, because "not failing yet" differs from "passing". ONCALL.md, the kit's policy template, calls these the three legs of `stale`.